# Lecture notes: the widest catch in each Claude SDK, and what escapes it

The Claude Python, TypeScript, and C# SDKs each offer a broad exception class. None of the three covers every failure.

**Python.** The `anthropic` package widens in steps. Per-status classes are narrowest, and `InternalServerError` gathers all 5xx responses. `APIStatusError` gathers every error response, as well as an error event within a stream. `APIError` adds client timeouts and connection failures that occur before a response. A dropped stream falls outside it. For 402, which lacks a class, catch `APIStatusError` and read `status_code`.

**TypeScript.** Classes hang off `Anthropic`. `InternalServerError` again means any 5xx. `APIError` takes error responses, stream error events, client timeouts, and pre-response connection failures, and it too misses a dropped stream. A 402 is found by catching `APIError` and checking `status`.

**C#.** Stream error events have a class to themselves, `AnthropicSseException`. `AnthropicServiceException` joins those events with all error responses. `AnthropicIOException` reports a connection that failed before a response. `AnthropicException` is the widest, yet two failures escape as .NET types: `System.IO.IOException` for a mid-stream drop and `System.Threading.Tasks.TaskCanceledException` for a client timeout, where the SDK stopped waiting.

| Failure | Python `APIError` | TypeScript `APIError` | C# `AnthropicException` |
| --- | --- | --- | --- |
| Error response | caught | caught | caught |
| Error event in a stream | caught | caught | caught |
| Connection failure before a response | caught | caught | caught |
| Client timeout | caught | caught | not caught |
| Dropped stream | not caught | not caught | not caught |